**How to check compatibility when adding the Zoom Meeting SDK to an Unreal project**

These steps follow the versioning reference for the Unreal Meeting SDK in the Zoom plugin for Claude, a partner-built plugin in the anthropics/knowledge-work-plugins repository on GitHub. The "wrapper" below is the Unreal layer through which a project uses the Zoom Meeting SDK.

1. **Start with the engine.** Validate that your Unreal Engine version is compatible first, and integrate the SDK only after that check.

2. **Check each API twice.** The wrapper has a C++ path and a Blueprint path. For every wrapper API that the project needs, confirm that it is available in both of them.

3. **Test what the docs borrow from Windows.** For methods that are unchanged, the wrapper's documentation refers to the base behavior of the Windows SDK. The Zoom plugin's reference treats such behavior as an assumption and says to verify it per wrapper release, so the check is repeated whenever you move to a different wrapper release.

4. **Write the results into a version matrix.** The recommended matrix crosses three things: the Unreal Engine version, the wrapper version and the Meeting SDK behavior. The outcomes of the earlier steps can be recorded there against the engine and wrapper versions they were found on.

Step 1 has a fixed place in the order, since the reference puts engine validation before SDK integration. Step 3 recurs, because the reference ties that verification to each wrapper release.